**Do I have to set up my terminal before using Claude Code? And is that the same thing as keybindings?**

No on both counts. The Claude Code CLI works in any terminal without configuration. You only touch terminal settings when a specific symptom shows up, for example Shift+Enter submitting your message instead of inserting a newline, or Option-key shortcuts doing nothing on macOS.

The two kinds of setup solve different problems. Terminal configuration gets your terminal to send the right signals to Claude Code. Keybindings change which keys Claude Code itself responds to. If a key press never reaches Claude Code correctly, fix the terminal; if you want Claude Code to react to a different key, edit the keybindings.